The built-in Microsoft 365 connector received OneNote, sharing links, and contact details in people search with Claude Desktop v19.9903.0 (2026-12-10), in third-party (3P) deployments. Each is available where the `scope` setting allows it. Timing matters for the rollout: new permissions should be added to `scope` only once every computer has this version.